An engineering lead is deciding whether his team should copy an automated pull request review command, and his first question is which tools it is permitted to use.

For the `review-pr` slash command in the anthropics/claude-cookbooks repository, the answer sits in the frontmatter, the block of settings at the top of `.claude/commands/review-pr.md`. Its `allowed-tools` line reads:

```
allowed-tools: Bash(gh pr checkout:*), Bash(gh pr diff:*), Bash(gh pr view:*), Bash(gh pr review:*), Bash(git diff:*), Bash(git log:*), Task, Read, Glob, Grep, AskUserQuestion
```

Six of the eleven entries are shell commands: four GitHub CLI subcommands (`gh pr checkout`, `gh pr diff`, `gh pr view`, `gh pr review`) and two git commands (`git diff`, `git log`). The other five are `Task`, `Read`, `Glob`, `Grep` and `AskUserQuestion`. The command uses `Task` to hand the review to a code-reviewer agent and `AskUserQuestion` to ask about posting.